One call at a time is how the SDK's `EnvironmentWorker` executes a session's tools out of the box in self-hosted Claude Managed Agents (beta). Before changing that, confirm that your tools tolerate concurrent invocation, since a larger limit lets separate session threads overlap their calls. Removing the cap entirely takes `None` in Python, `null` in TypeScript or `-1` in Go. The option, which starts at 1, is `max_concurrent_calls` in Python, `maxConcurrentCalls` in TypeScript and `MaxConcurrentCalls` in Go.